`auto` is a permission policy in Claude Managed Agents (beta) that lets the server allow a tool call, deny it, or pause it for approval. It suits long runs: a person cannot approve every call, so the server checks each one instead. Pair it with limited networking, a key with narrow permissions, a budget, and an alert on idle sessions. `auto` is not a human checkpoint. A tool whose calls a person must review before they run needs `always_ask`.